# What `opus` and `sonnet` meant in Claude Desktop after v19.39161.7

Claude Desktop v19.39161.7, released on 2026-12-21, added support for two models: Claude Opus 5.6 and Claude Sonnet 5.6. The release mattered most for third-party (3P) deployments, in which the app reaches models through a provider such as Amazon Bedrock, Vertex AI or Foundry, or through a gateway. On those deployments, Claude Sonnet 5.6 works best with v19.39161.7, so administrators were told to update computers before people chose that model.

## The family names moved forward

`opus` and `sonnet` are short names that each stand for a specific model. On 3P deployments, the release made `opus` mean Opus 5.6 and `sonnet` mean Sonnet 5.6, with all providers and with most gateways. In two cases the names kept older models:

- Amazon Bedrock in Europe, Japan and Australia, where AWS has the new models only as `global.`
- Bedrock Mantle, for as long as it lacks the new models

## Taking control of the names

`inferenceModels` is the setting in which an administrator lists models. To choose what `opus` or `sonnet` means, the administrator sets `anthropicFamilyTier` on one of its entries. A list that held only older versions was unaffected by the change.

## Effect on new sessions

The new meanings also reached some deployments that left `inferenceModels` unset. When the provider gives no model list, as with Vertex AI, Bedrock Mantle, Foundry and some sign-in methods, a new session with no saved model began starting on whatever `opus` now meant. Foundry differed: there, such a session started on what `sonnet` meant. An administrator who wanted to keep an older model had to list it in `inferenceModels`.